**Model access on the Models page: unblocking Claude Tag**

**Model access**, on the **Models** page at `claude.ai/admin-settings/models`, is where an Owner or Admin turns Claude Sonnet 5 back on after it was switched off for an Enterprise plan organization. Claude Tag's permission checker runs on Claude Sonnet 5 and blocks normally allowed actions while it is off. If members use personal connectors in channels, turn on Claude Opus 5 there too. Sessions and routines keep the models chosen for them, auto mode allow rules already added can stay, and a routine picks up the change on its next run.